**Deciding How to Respond to a Vendor's Verification Portal Link**

A company that uses Claude inside a software vendor's product can work through four questions before applying to Anthropic for zero data retention or Enterprise Frontier Safeguards (EFS, in beta).

**Did a vendor ask the company to apply?** If so, the vendor's link is the correct route, and it covers requests sent through that vendor's product, for example a coding assistant or a customer support tool. If no vendor asked, the standard Enterprise Frontier Safeguards application is the one to use.

**Has Anthropic approved the company before?** An approved company skips the application. It uses the link to connect its organization in the Verification Portal, Anthropic's site for applying to programs, and continues to the step for finishing setup.

**Is the right person signing in?** The applicant needs the Organization Admin role in the company's organization on the Claude API, and an individual account can't apply. The same role is required in every organization already linked to that one in the portal. The sign-in has to use a work email address on the company's domain.

**Is the use internal?** Approval through a vendor extends only to the company's internal use, and the application asks for confirmation of that. EFS itself has the same default limit. It is for an organization's internal use only, unless Anthropic approves the company to offer EFS to its customers.

An applicant who has a vendor's request, holds the required admin roles, and can confirm internal use can go on to check the remaining program limits and gather company details.